**`usage.list_cost` encoding in Managed Agents**

`usage.list_cost`, the tracked list-price spend of a Claude Managed Agents session, is encoded the same way as a session budget's amount: an integer string in minor units, where `"50"` is fifty cents. Every other cost amount that the beta Managed Agents API returns follows this encoding too. A small Python helper (the cost fields need `anthropic>=0.121.0`) converts any of them to dollars:

```python
from decimal import Decimal

def usd(money) -> str:
    return f"${Decimal(money.amount) / 100:.2f}"
```

An amount of `"12"` renders as `$0.12`.